The cost meter in a grant-writing tool for small charities shows figures that are far too high. Its developer has been adding up the totals from every usage report the agent session sends.

In Claude Managed Agents (in beta, header `managed-agents-2026-04-01`), that report is the `session.usage` event, and it is cumulative. Each one is a snapshot of the session's usage so far and its tracked list cost. Summing snapshots counts the same work repeatedly, so the meter should display the most recent snapshot.

The event carries the session's usage totals and also the session's budget, if it has one. That lets the tool show spending beside the limit, provided it handles sessions without a budget. A budget's amount is in cents, so "500" means $5.